A report in PDF form may hold charts, tables and pictures as well as text, and Claude can read all four when you send the file, through the Claude Platform feature called PDF support. If readers also need to see which exact passage backs each claim in Claude's answers about your documents, the feature to use is Citations.